**Cheapest and fastest Claude model?**

Haiku is both. Anthropic's July 24, 2026 article "Claude models explained: choosing the best model for your use case" called Haiku its lowest-cost and fastest model class. Haiku models are designed for high-frequency workloads where latency and cost matter.

Haiku is one of four classes that the article listed in the Claude family, alongside Fable, Opus and Sonnet. The same article's default advice was to begin with the most intelligent generally available model and test lower tiers as latency- or cost-sensitive use cases arise.